**How rulebook gaps come to light**

In the Claude Code Migration Kit, files are translated against a rulebook, and the rulebook is amended when a gap appears. The kit's run notes show gaps surfacing at different stages.

The earliest came during the Step 1 skeptic round of Run 1, the port of toml 0.10.2 from Python to TypeScript. Every inventory row was confirmed, 20/20, yet the reviewers found 7 evidence-quality defects. These included off-by-one citations and a row claiming that Python and JS "misbehave identically" where Python raises TypeError and JS silently no-ops. A dynamically created sentinel class, inexpressible in TypeScript, was raised as UNKNOWN. Amendment A1 answered it with a Symbol brand.

A second gap appeared in Step 2 of the same run, in the bakeoff between a rule-following translator and a native one. In one case both were wrong. The rule-following translator silently emitted the corrupted output `"01xundefined"` where Python crashes, and doing so was fully legal under the rules as they stood before amendment. According to the notes, this bug class would have replicated across the whole fan-out.

The third example comes from Run 2, the port of tinyexpr from C to Rust, where the gap stayed silent until a test failed. The C code uses one sentinel, NULL, for both allocation failure and structural parse errors, and the translation mapped both cases the same way. A rule amendment was written, and a sweep then found the same pattern in three more places that no test exercises. The notes tally the episode as one failing test, one amended rule and four corrected sites, and offer it as evidence for the fix-the-rule-not-the-instance loop.